The onboarding guide for a marina's berth-booking assistant has two tracks, because some customers host on Amazon's cloud and others on Google's. Its author planned one shared first step for both tracks: sign in through the browser with Anthropic's `ant` command-line tool.

That step belongs in neither track. `ant auth login` doesn't apply to Claude Platform on AWS or to Claude Models on Google Cloud (Anthropic managed). Each platform has its own environment variables or flags:

- AWS (`ant` 1.42.0 or later, newer for `ant apply`): `AWS_REGION` and `ANTHROPIC_AWS_WORKSPACE_ID`, or `--aws-region` and `--aws-workspace-id`.
- Google Cloud: `ANTHROPIC_GOOGLE_CLOUD_PROJECT` and `ANTHROPIC_GOOGLE_CLOUD_WORKSPACE_ID`, or `--google-cloud-project` and `--google-cloud-workspace-id`.

Both tracks also need a warning that other credentials, such as an exported `ANTHROPIC_API_KEY`, can outrank these settings. Running `ant auth status` shows which credential source won.